**We set a named AWS profile for Claude Desktop. Can SSH hosts just use my admin profile under that name? It's already there and saves setup.**

Avoid that. When `inferenceBedrockProfile` (the AWS named profile for inference credentials) is set in Claude Desktop on 3P, a Code session over SSH to a Linux or macOS host signs in with that host's profile of the same name. Claude's `aws` commands on that host use the profile too, so give it inference access only.

Each user needs the profile on each host they connect to; having it on the local computer does not cover the remote side. One exception applies: with `claudeCodeProcessWrapperEnabled` on, a host's launcher leads.